**Should my alert for uncapped spenders fire when a limit lookup by ID returns no amount?**

*I follow each `spend_limit_id` and flag nulls.*

It shouldn't, because that lookup can't answer the question. `GET /v1/organizations/spend_limits/{id}` in the Claude Enterprise Spend Limits API returns a configured spend-limit row, and a `null` `amount` on such a row says only that no numeric limit is set. It doesn't tell you whether the member is unlimited or held to included usage.

Base the alert on the member's effective row from `GET /v1/organizations/spend_limits/effective`. On that row, `null` means unlimited and `"0"` means the member can't use Claude beyond their plan's included usage.